Five YAML frontmatter fields configure a hookify rule that blocks `rm -rf`. They give the rule a name, switch it on, tie it to `bash` events, supply a regex pattern and set the action taken on a match:

```yaml
name: block-dangerous-rm
enabled: true
event: bash
pattern: rm\s+-rf
action: block
```

These settings open the example file `dangerous-rm.local.md` in the hookify plugin of anthropics/claude-plugins-official, where they define the rule called `block-dangerous-rm`.